**Preventing drift between a producing and a consuming skill**

If the skill that emits data also owns the definition of that data, the definition tends to slide toward what suits the emitter, and the skill reading it learns of the change only in production. Claude for Manufacturing, a plugin in anthropics/claude-plugins-official, gives this as its reason for placing each definition outside both skills. The standalone definitions are its handoff contracts, stored as separate files in `shared/contracts/`.